A data engineer at a retailer uses Claude through her company's AWS setup. She wants to classify a large pile of customer reviews in one submission, but the script she copied points at `api.anthropic.com`, and she needs the address for her environment.

The feature she wants is the Message Batches API, which processes multiple Messages API requests at once. On Claude Platform on AWS, a batch is created with a POST request to a regional AWS host:

```
https://aws-external-anthropic.$AWS_REGION.api.aws/v1/messages/batches
```

`$AWS_REGION` stands for her AWS region and becomes part of the hostname. The path, `/v1/messages/batches`, matches the one used on the Claude API. The credentials must change along with the host: the Claude Platform on AWS curl example signs the request with AWS SigV4 and sends an `anthropic-workspace-id` header.